`/brief` is a skill in the legal plugin of Anthropic's GitHub repository anthropics/knowledge-work-plugins, defined in the file `legal/skills/brief/SKILL.md` under the name `brief`. It generates contextual briefings for legal work and supports three modes: the daily brief, the topic brief and the incident brief. The skill carries an explicit warning that it assists with legal workflows but does not provide legal advice, and that qualified legal professionals should review its briefings before anyone relies on them.